# Reading `true` and `false` in Claude's thinking capability flags

The Models API describes each available Claude model with a `capabilities` object, and two of its entries concern ways to reduce thinking. `thinking.types.disabled` corresponds to the request setting `thinking: {type: "disabled"}`, which switches thinking off. `thinking.types.between_tools` corresponds to `thinking: {type: "between_tools"}`, which removes up-front thinking. Each entry has a `supported` value, and the two possible values carry unequal weight.

A `false` is conclusive: the model rejects that setting with a 400 error. Claude Sonnet 5.5 reports `false` for `disabled`, so a request to that model cannot turn thinking off this way.

A `true` is weaker. It says that the model accepts the setting, while the API may still reject a particular request on other grounds. The effort level is one such ground, because a model may not allow a given level with thinking off or with `"between_tools"`. Claude Sonnet 5.5 reports `true` for `between_tools`, which makes the setting available without vouching for every request that uses it.

For `disabled`, `true` has a second ambiguity. A model with no thinking support also reports `true`, so the value cannot distinguish a model whose thinking can be switched off from one that never thinks.

| Flag value | Safe conclusion | Unsafe conclusion |
| :-- | :-- | :-- |
| `disabled`: `false` | The setting returns a 400 error | `between_tools` is rejected too |
| `disabled`: `true` | The setting is accepted | The model can think |
| `between_tools`: `true` | The setting is accepted | Any effort level works |

The same caution about `true` applies to `server_tools` and `async_tools` in that object, where organization settings or HIPAA readiness can cause a failure.